A proxy that rewrites outbound model requests deserves a check before self-hosted Claude Managed Agents is upgraded from version 0.16.0 or anything older. One particular rewrite can cause the new release's calls to the inference provider to fail, and the fix is to disable that behavior on the proxy. The rewrite to look for is the addition of `cache_control` to model calls.